Delete file, the Claude API's Compliance API endpoint `DELETE /v1/compliance/apps/chats/files/{claude_file_id}`, answers a successful call with HTTP 200 and a JSON body like this one:

```json
{
  "claude_file_id": "claude_file_xyz789",
  "id": "claude_file_xyz789",
  "type": "claude_file_deleted"
}
```

Here `claude_file_id` names the deleted file, `id` is a deprecated field with the same value, and `type` confirms the deletion. The file is then permanently gone.